The organizational prefix, in SEP-2640 (the MCP Skills Extension, created 2026-04-23), is whatever comes before the last segment of `<skill-path>` in a `skill://<skill-path>/<file-path>` URI. The server chooses it, and servers MAY use it to arrange Agent Skills hierarchically by domain, team, version or any other axis. The last segment is the skill's `name`. In `skill://acme/billing/refunds/SKILL.md`, the prefix is `acme/billing` and the name is `refunds`. A prefix is optional: `skill://git-workflow/SKILL.md` has none, and its name is `git-workflow`.